Availability at the level of a single Event Type has its own set of tool names in Claude. Available times are covered by `event_types-list_event_type_available_times`. The availability schedule is covered by a pair: `event_types-list_event_type_availability_schedule` for listing and `event_types-update_event_type_availability_schedule` for updating. These three belong to Calendly, whose Claude marketplace listing shows them among its tools.